**Keeping human approval when a session supplies its own tools**

Suppose an agent's toolset holds every call for a person's approval, but an application starts sessions that supply their own tool definitions. In Claude Managed Agents on Amazon Bedrock (beta), what such a session sends takes the place of the agent's tools, so the approval setting has to be repeated in it. This session-level replacement is the override of the agent's tools, and the permission policy to repeat there is the one that makes each call wait:

```json
{"type": "always_ask"}
```